# Worked example: checking a model ID at startup

A team lets operators choose the model for a Claude Managed Agents deployment through a settings file. To catch typing errors early, their Python service compares the value with the list of supported models.

```python
BETA_HEADER = "managed-agents-2026-04-01"

SUPPORTED = {
    "opus": [
        "claude-opus-5-6", "claude-opus-5-5", "claude-opus-5",
        "claude-opus-4-8", "claude-opus-4-7", "claude-opus-4-6",
        "claude-opus-4-5-20251101",
    ],
    "sonnet": [
        "claude-sonnet-5-6", "claude-sonnet-5-5",
        "claude-sonnet-5", "claude-sonnet-4-6",
    ],
    "fable": ["claude-fable-5-2", "claude-fable-5-1", "claude-fable-5"],
    "mythos": [
        "claude-mythos-5-2", "claude-mythos-5-1",
        "claude-mythos-5", "claude-mythos-preview",
    ],
    "haiku": ["claude-haiku-5-5", "claude-haiku-4-5-20251001"],
}

def is_supported(model_id):
    return any(model_id in ids for ids in SUPPORTED.values())
```

The list holds twenty IDs in five families: seven Opus, four Sonnet, three Fable, four Mythos and two Haiku.

Three trial values show why the check compares whole strings. `claude-sonnet-4-6` passes, and it is the only Sonnet ID on the list from before version 5. `claude-mythos-preview` passes even though it contains no version number. A value that an operator builds by analogy, such as swapping `opus` for `haiku` in `claude-opus-5-6`, fails, because the supported Haiku IDs are `claude-haiku-5-5` and `claude-haiku-4-5-20251001`.

The constant at the top holds the beta header for Managed Agents, `managed-agents-2026-04-01`. The team keeps it beside the model list because the feature is in beta wherever it is offered. That status applies on all four supported platforms: the Claude API, Amazon Bedrock, Claude Platform on AWS, and Claude Models on Google Cloud (Anthropic managed). Moving the deployment from one of these to another would not take it out of beta.